**Q: A teammate mentioned a "claude-api skill." Is that some paid add-on, and what does it do?**

The `claude-api` skill is an open-source Agent Skill. An Agent Skill is a package of material that Claude loads to help with a particular kind of task, and this one holds up-to-date API reference material, SDK documentation and best practices for building applications with Claude.

Its content targets two Anthropic surfaces. The first is the Messages API, the primary surface for sending requests to Claude. The second is Claude Managed Agents, a beta surface where Anthropic hosts stateful agents for you. When Claude helps you write integration code for either one, the skill supplies detailed, current reference material for that work.